Nesting an agent's settings under a wrapper key, as in `{"agent": {"name": ..., "model": ...}}`, does not match the shape that Claude Managed Agents uses for agent definitions. Each setting sits at the outermost level, side by side with the rest:

```json
{
  "name": "Log reader",
  "description": "Summarizes build logs",
  "model": "claude-opus-5-5"
}
```

This layout is what is meant by calling the `/v1/agents` API flat. It applies to every agent field, including `system` and `tools`.